# Troubleshooting: unexpected results from List Telemetry Destination Workspaces

This entry covers `GET /v1/organizations/telemetry_destinations/{destination_id}/workspaces`, the beta Claude API organization endpoint that lists the workspaces on a telemetry destination's workspace list.

**The page comes back empty.** Check the destination's `workspaces.type`. A destination of type `all` does not keep a workspace list, so an empty page is the expected answer, and retrying will not change it.

**An archived workspace appears in the results.** This is normal. The endpoint does not filter out archived workspaces, so they are returned alongside the others on the list.

**Only 20 workspaces are returned, but more were expected.** Twenty is the default page size when the `limit` query parameter is left out. Raise `limit` to as much as 1,000 (its minimum is 1), and look at `next_page` in the response. A non-null `next_page` means another page exists.

**The script keeps receiving the first page.** A request without the `page` query parameter always gets the first page. Copy the `next_page` value from the previous response into `page` on the next request. The value is an opaque cursor, so it is not a page number to increment or a string to build by hand.

**The loop never ends.** The stopping signal is `next_page` being null, which marks the last page. A loop that drops `page` once the cursor is null starts over at the first page.

**It is unclear which ID belongs in the path.** The `destination_id` path parameter is the ID of the telemetry destination, a string starting with `tdst_`. It is not a workspace ID.